A shopping assistant builds its list of approved stores from names that staff paste in from emails and spreadsheets. Reviewers check the list by eye, and an entry that reads as `amazon.com` gets approved.

Looking is not a sufficient check for domain filters on Claude API server tools such as web search and web fetch. Unicode characters in a domain name can get past `allowed_domains` and `blocked_domains` through a homograph attack, where a lookalike letter stands in for the expected one. A name that starts with the Cyrillic letter shaped like a Latin "a" appears identical to `amazon.com` and is a separate domain.

Allow and block lists should hold ASCII-only names, and entries already saved should be audited. A line of Python finds the suspects:

```python
allowed_domains = ["amazon.com", "example.com"]
suspects = [d for d in allowed_domains if not d.isascii()]
```